The Corporate CLA is the Contributor License Agreement that an employer signs, as described in the CONTRIBUTING.md of the GitHub repository anthropics/k12-teacher-skills. It applies when someone contributes on behalf of their employer and that employer may have rights in the contribution. In that situation the employer should sign it. The signing is arranged by contacting opensource-cla@anthropic.com.